`/docs/en/about-claude/` is a path on platform.claude.com that holds three reference pages about Claude models. Appending `pricing` gives the Pricing page, the full price list with batch discounts and prompt caching rates. Appending `models/model-ids-and-versions` gives "Model IDs and versioning", which explains model IDs, aliases and pinned snapshots. Appending `model-deprecations` gives "Model deprecations", with lifecycle status and retirement commitments for every Claude model. Only the model IDs page has the extra `models/` segment in its address.